**Q: A colleague told me the Zoom Contact Center iOS SDK has separate services for chat, video, ZVA and scheduled callbacks, four in all. Does the Zoom plugin's skill back that up?**

It does. The `contact-center/ios` skill in the partner-built Zoom plugin, part of Anthropic's `anthropics/knowledge-work-plugins` repository, lists exactly four services in its summary of the Zoom Contact Center SDK for iOS:

- `chatService`
- `zvaService`
- `videoService`
- `scheduledCallbackService`

These four names match the four kinds of native iOS integration that the skill's description says it is for: chat, video, ZVA and scheduled callback. In the same summary, the skill names `ZoomCCInterface.sharedInstance()` as the SDK's manager object.